`permissions.ask` is a Claude Code array of permission rule strings, valid in any settings file. Matching tool uses prompt for confirmation even in a permission mode that would otherwise approve them, such as `acceptEdits` or `bypassPermissions`. In `dontAsk` mode, Claude Code denies a matching tool use instead of prompting.

```json
{
  "permissions": {
    "ask": ["Bash(git push *)"]
  }
}
```

There are exceptions. A matching tool use can run without approval if a `PermissionRequest` hook or a mod allows it, and with sandbox auto-allow, sandboxed commands can skip a bare `Bash` ask rule.